**Accepting several picks for one question**

A user may want to choose more than one card before answering. In the AskUserQuestion HTML previews demo, a TypeScript Claude Agent SDK sample, each pick returns a single label, so the code needs adjusting. Collect the clicked labels in `pick()`, give the user a "Done" button to finish, and combine the labels into one answer value separated by a comma and a space:

```ts
const answer = selectedLabels.join(", ");
```

Here `selectedLabels` is the array that `pick()` has gathered. The limitation belongs to the demo alone; the `AskUserQuestion` tool already allows multiple selections on any question set to `multiSelect: true`.